The Claude Tag API manages Claude Tag, which is Claude acting as a teammate in Slack. Access is packaged in Bundles: named sets of access, such as connectors and repositories, that Claude can use in a Slack channel or workspace. An Enterprise Admin API key views Slack settings and Bundles with `read:claude_tag`. With `write:claude_tag` it sets up and removes channels, changes settings, attaches and detaches Bundles, and edits a Bundle's instructions, repositories, plugins, credentials, and domains.